**When I change my agent's system prompt, does the old definition get overwritten?**

*I assumed an update in Claude Managed Agents edits the agent in place, like a row in a database. Is that right?*

No. In Claude Managed Agents (beta), an agent is the persistent object that holds the model, system prompt and tools, and that object is immutable per version. An update that changes the agent does not modify the existing version. It creates a new version instead.

If you edit the system prompt through the Go SDK's `client.Beta.Agents.Update`, for example, the version you started from stays as it was, and the revised prompt belongs to a new version of the same agent. Think of the agent as a series of fixed versions under one ID, not as a single mutable record.